"Automatically approve," or Auto, is the Claude in Chrome permission mode in which Claude keeps working without stopping to ask about every step. Instead, it reviews each action for safety, for example by checking for data exfiltration or prompt injection, and automatically blocks anything it determines to be unsafe. Users see fewer prompts than in "Manually approve," but the safety checks still run in the background, and Claude pauses to ask when needed.